A member of a hedge fund's risk committee notices that every shock the committee reviews is a rerun of a crisis that has already happened. He asks whether the firm could also test situations that have no historical twin.

In Anthropic's guide "The AI investment firm", this falls under designing and testing new stress scenarios. Agents propose new coherent scenarios and run each one through the firm's risk engine. They then explain which positions drive the P&L, the profit and loss, under each scenario. The guide does not present the new scenarios as a replacement for the historical ones. Risk committees review them next to the standard set that replays past market events. In that arrangement, his committee would keep its familiar replays and also see the proposed scenarios, each with an account of the positions behind the result.